`user_ids[]` scopes the Compliance API remote session list (`GET /v1/compliance/apps/sessions/remote`, Claude Enterprise only) to specific people. It takes between 1 and 10 values, and the IDs come from the List organization users endpoint. Matching is done against the user who owns the session. Since an agent-owned session has no owning user, such sessions drop out whenever the parameter is set, and that includes agent-owned Claude Tag sessions.